Outbound traffic at Marta's manufacturing company is blocked by default, and a colleague's attempt to link Claude to internal MCP (Model Context Protocol) servers cannot get through. Marta, who owns the firewall, asks for an exact list of destinations.

MCP Tunnels (private beta) needs three outbound paths. One-time setup reaches `api.anthropic.com:443` for tunnel provisioning. cloudflared, Cloudflare's tunnel agent, reaches the Cloudflare edge on port 7844 TCP/UDP, at `198.41.192.0/19` and `2606:4700:a0::/44`. The MCP Gateway, which Anthropic provides, reaches the company's MCP servers for upstream traffic. Cloudflare's tunnel firewall documentation holds the authoritative IP list, so Marta should check the ranges there. If the team deploys with Helm, it can enforce this egress restriction by enabling the chart's `networkPolicy` value.